cr-review is a skill in the GitBook plugin for Claude that reviews GitBook change requests from the agent, working through the GitBook MCP server. It is the reviewer-side companion to another skill in the plugin, cr-create. The two cover the same operations: cr-create from the authoring side and cr-review from the reviewing side.